`include_archived` is an optional Boolean argument on the `anthropic_beta_environments` data source of the Anthropic Terraform provider. It includes archived environments in the response, which the data source exposes as the read-only list `items`. Inside the data source's configuration the argument is written as a plain Boolean assignment:

```hcl
include_archived = true
```